**Getting an explained, context-aware denial for a shell command**

When a Claude Code plugin should tell the user in natural language why a shell command was refused, weigh the context, and judge intent where a script would compare literal strings, Anthropic's plugin-dev hook migration guide points to one tool. The guide also says this approach catches all variations and patterns, lets new criteria be added easily and requires no script file. The tool it describes is a prompt hook for Bash validation, a hook in which an LLM evaluates the command against a prompt.